Even a well-designed PowerPoint or PDF that reflects a brand can serve as raw material for a reusable design system, since Claude extracts colors, layout patterns, and typographic choices from it. Screenshots, web flows, and existing design files work too, as do separate logos, color palette files, and typography specimens. For a repository such as a React component library, link or upload it and Claude reads the components and styles. All of these inputs are accepted by standalone Claude Design, found at claude.ai/design.